**Structured output after multi-step tool use in the Claude Agent SDK**

Structured outputs in the Claude Agent SDK let a developer describe, in JSON Schema, the data an agent must hand back. Setting a schema does not limit the agent to a single step. The agent chooses its own tools, runs as many of them as the task needs, and merges what it learned into one response that fits the schema.

A TODO tracker shows the idea. The prompt is "Find all TODO comments in this codebase and identify who added them". No tool is named in that sentence. The agent searches the files with Grep, then uses Bash to run git commands and collect blame information (git's record of who changed each line) for every comment it found. Both sets of findings come back as a single object of this shape:

```json
{
  "type": "object",
  "properties": {
    "todos": {
      "type": "array",
      "items": {
        "type": "object",
        "properties": {
          "text": { "type": "string" },
          "file": { "type": "string" },
          "line": { "type": "number" },
          "author": { "type": "string" },
          "date": { "type": "string" }
        },
        "required": ["text", "file", "line"]
      }
    },
    "total_count": { "type": "number" }
  },
  "required": ["todos", "total_count"]
}
```

At the top level, the `todos` array and the numeric `total_count` are both mandatory. Inside each item, five properties are declared but only `text`, `file` and `line` are listed in `required`. The two strings `author` and `date` are optional, and leaving them out of that array is what makes them so. The reason is practical: git blame data might not exist for every file. Where the agent finds the information it fills the fields in, and where it cannot, it omits them.